**Does Rori pitch its math lessons to whatever grade the student is enrolled in?**

No. Rori, the Claude-supported math tutor from Rising Academies, tailors learning to a student's actual ability rather than nominal grade level, according to Anthropic's case study. Owen Henkel, Product Manager at Rising Academies, gave the rationale: "There's robust evidence that teaching students at their current level, with practice opportunities and immediate feedback, is highly effective. It's one of the few approaches that consistently works." The case study adds that this approach builds confidence as students progress at their own pace.